**Q: I heard monday.com rebuilt its whole product around Claude. Is that true, or did it just add a chatbot?**

It is true. According to a claude.com article by Aleksandra Todorova dated August 20, 2026, monday.com rebuilt its work management platform around Claude after it hit a ceiling with add-on AI features. The result is what the article calls an agent-first product, rearchitected from the ground up around a human-agent collaboration model, with AI woven into work at every level. The article says that, with Claude at the core, the new platform handles the technical complexity so that customers can use AI inside workflows they already know.